# Decision guide: choosing `ttlMs` and `cacheScope` for an MCP prompt list

A server that implements Model Context Protocol (MCP) version 2026-07-28 has two caching decisions to make whenever it answers `prompts/list`. Both fields are required members of `ListPromptsResult`, so neither can be skipped.

## How long does the list stay good?

Set `ttlMs`, a number of milliseconds. It works as a hint about how long a client MAY hold the response in cache before re-fetching, and its semantics parallel the HTTP Cache-Control max-age directive.

- **Choose 0** when the list should not be relied on after delivery. The response SHOULD then be regarded as stale immediately, and the client MAY re-fetch each time it needs the result.
- **Choose a positive number** when the list can be reused for a while. The client SHOULD treat the result as fresh for that many milliseconds, counted from when it received the response.

## Who can reuse the cached copy?

Set `cacheScope`, which states the intended scope of the cached response. It accepts two values, modeled on HTTP `Cache-Control: public` and `Cache-Control: private`.

| Value | What it says | What caches do |
|---|---|---|
| `"public"` | The response has no user-specific data. | Any client or intermediary, such as a shared gateway or caching proxy, MAY cache it and serve it across authorization contexts. |
| `"private"` | Reuse is confined to one authorization context. | The response MAY be cached within that context only, and caches MUST NOT be shared across contexts. |

An access token illustrates the boundary: under `"private"`, a different access token requires a different cache. Because `"public"` declares the absence of user-specific data, a list that contains such data takes `"private"`.